Marta builds a desktop coding tool that runs agent commands under a restricted Windows account. An earlier setup let those commands read one of her folders. She has since put it on the list of places to keep closed, yet the commands can still read it.

In Anthropic Sandbox Runtime (srt), whose Windows support is in alpha, this is the one case of the profile read grant that calls for action: a protected path that stays readable through an access-list entry srt wrote itself. It arises in two ways. In the first, the path carries an allow from an earlier run, is on the exclusion list now because the built-in list grew or the user added an exclusion, and its access list can no longer be written. In the second, a directory was granted whole, something beneath it became an exclusion, and the directory cannot be rewritten.